**Q: Realistically, how finished is a first draft from Claude Cowork? I'd like a number from someone who writes strategy docs for a living.**

Daniel Jacobson, HubSpot's Director of Product Management for Developer Products, put it at usually 60 to 70% of the final shape for his strategy memos and decision docs. Most of his revision goes into sharpening claims, cutting hedge language, and adding what he called "the spiky take only I can write." He said the unlock isn't "AI writes my doc." The gain he pointed to was speed: the time from idea to reviewable draft collapsed from two hours to twenty minutes.